**Surely any HTTP client handles a redirect? Our dispatcher's base URL is a friendly alias that bounces to the real server, and I'd rather leave it alone for the upgrade from self-hosted Claude Managed Agents 0.16.0 on Kubernetes.**

The new dispatcher doesn't follow redirects, so leaving the alias can make requests to the new release fail. When you upgrade from 0.16.0 or earlier and the dispatcher's `ANTHROPIC_BASE_URL` answers with a redirect, set it to your server's final address.

Don't edit the value while the dispatcher is up. The dispatcher manages sandboxes, and changing its `ANTHROPIC_BASE_URL` or proxy while it runs can make it delete sessions' files. Stop it first with steps 1 through 3 of the "Stop running work" procedure, and confirm that reading a session through the final address returns `200` before continuing.